**What `amount` covers in the Claude for Government Analytics API**

`amount`, the estimated cost in US cents in the Claude for Government Analytics API (beta), covers usage on self-managed tiers only. If your agency buys seats, usage on Anthropic-managed tiers is covered by the seat price and adds `0` to `amount`. That usage isn't missing from the API as a whole, because the token figures and the request figures still include it. `amount` remains an estimate and is not your invoice.